Early removal takes the first install off a Claude Enterprise MCP tunnel before the second install of a certificate option change is set up. Three conditions must all be true. The second install needs a certificate authority (CA) that isn't on the tunnel yet. Another install uses the tunnel's second CA. No other install, except added hosts, shares the first install's CA. If so, remove the first install's added hosts and then the first install. If any condition is false, skip the step.